**We have clusters everywhere: EKS, AKS, a few self-managed ones, plus some services with SPIFFE identities. What token would each present to call the Claude API without static keys?**

Workload Identity Federation, which exchanges a signed JWT from your identity provider for a short-lived Anthropic access token, covers all of them:

- **EKS on AWS:** projected service-account tokens.
- **AKS:** Entra Workload ID, through Microsoft Entra ID.
- **Self-managed and on-premise Kubernetes:** projected service-account tokens.
- **SPIFFE workloads:** JWT-SVIDs, issued by SPIRE, Idira Secure Workload Access, or another conformant issuer.

In the Claude Console's **Connect workload** wizard, AWS, Microsoft Entra ID and Kubernetes each have their own provider tile, while SPIFFE goes through **Custom OIDC**.